Every night, a job turns call-center transcripts into coaching tips for forty telecom retailers, using Claude on Vertex AI. A spreadsheet maps requests to retailers, but that mapping never leaves the team's own systems. To have requests attributed per retailer, so that a safety enforcement action can land on one customer instead of the organization, the team needs user profiles.

Vertex AI lacks the `/v1/user_profiles` endpoints, so registration happens elsewhere: in a Claude API organization or in an organization on Claude Platform on AWS. The team creates one profile per retailer, stores each `uprof_` ID, and links its Google Cloud project to that organization. The link must exist before any ID is sent.

Each request then carries the `anthropic-user-profile-id` header; the SDKs offer a `user_profile_id` argument for it. Success from Vertex AI doesn't confirm that the ID matches a profile.